# Worked Example: What the Pane Sees During an Uplift

Suppose a team uses the Code Modernization plugin for Claude Code, with its early-access live progress pane turned on, and the workspace holds two systems, `billing` and `orders`, both under `analysis/`. The pane would follow the first of them by default (with nothing under `analysis/`, it would take the first under `legacy/`). The team sets `system` to `orders`, a valid name since names may use letters, digits, `-` and `_`. They also set `track` to `uplift`, which pins that way of modernizing; `transform` and `reimagine` are the other pins, and the default `auto` would follow whichever way the commands were working.

**Sizes.** If the plugin's map gave line counts, the pane measures sizes in lines. Where the units were read straight off the tree, it counts bytes of source. A 2 MB binary sitting in a test folder counts as 400 KB, the cap for any single file, so that such a file is not taken for the system's bulk.

**Changed modules.** For an uplift, the pane finds changed modules by comparing the working copy with the legacy tree by file name and size. It does this with the file API alone and runs no program inside either tree. An earlier edit that swapped one character and left the file exactly the same size is invisible to that comparison. A test run in the module, or a write during the session, shows it.

**Seeing the update.** Nobody presses refresh, because the pane has no such button. It reads the files again after a command writes, at the end of a turn, and every 20 seconds while idle.